Choosing how to define Claude tools for the beta tool runner in the Anthropic TypeScript SDK comes down to Zod. Both available approaches are type-safe. For Zod validation, which is recommended and needs version 3.25.0 or later of Zod, the helper is `betaZodTool()`. For definitions written as JSON Schema with no Zod involved, the helper is `betaTool()`, and any runtime validation of Claude's input then belongs inside the tool's `run` function.